A remote freelance coder faces a dropdown offering both "other" and "unspecified" versions of a diagnosis. The note gives the condition's name and nothing more, and he isn't sure whether the two choices mean the same thing. They do not, according to the `icd10-cm-skill` in Anthropic's Claude for Healthcare plugin. "Other specified" codes (.8, .59) are used only when the note names a specific subtype that has no ICD-10-CM code of its own. When no subtype is documented, the unspecified code applies rather than "other". For example, the skill codes "psoriatic arthritis" with no subtype as L40.50. The coder's test is whether the clinician named a subtype. If one is named and lacks its own code, he chooses "other specified"; if none is named, he chooses unspecified.